Eight tools give Claude its access to Medicare Part B coverage policies in the CMS Coverage Database. Four have names that begin with "search": `search_articles`, `search_lcds`, `search_nca_cals` and `search_ncds`. Two begin with "get": `get_contractors` and `get_ncd`. The remaining pair are `sad_exclusion_list` and `whats_new_national`. All eight belong to the CMS Coverage Connector, listed as "CMS Coverage" in the Claude marketplace, whose policies include National Coverage Determinations (NCDs) and Local Coverage Determinations (LCDs).